**How Draining starts and ends**

**Draining** appears under **Storage destinations** in the Claude Console once a customer-owned Amazon S3 bucket has been taken off its last workspace in Enterprise Frontier Safeguards (EFS, beta). While the status shows, keep the bucket and Anthropic's access to it. Deleting the storage destination ends **Draining**. Claude Platform on AWS is the exception: there the bucket stays **Draining**, so plan on keeping the bucket and Anthropic's access.